**Getting everyone, or just a few people, from user preferences**

A plain request for saved Claude instructions skips two kinds of member: those who set neither their claude.ai nor their Cowork instructions, and those whose instructions the endpoint withholds. To see the whole current membership, with `null` standing in for unset and withheld values, add `include_unset=true`. To look at specific people in the default list or the full one, supply their IDs, 10 at most, in `user_ids[]`. Both parameters belong to the Claude Compliance API `user_preferences` endpoint, in beta for Claude Enterprise organizations only.